Combining complementary sources is a practice for getting a complete sprint retro from Claude Cowork. Linear tickets and Slack conversations make such a pair. Tickets say what moved during the cycle, and Slack says why. With both available to Claude through their connectors, the retro covers the whole story, including the reasons behind slipped work that the tickets don't capture.